The instructions addendum is a component of an @Claude identity profile, the named, reusable bundle of policy described in the `config-guide` skill of the `claude-tag-troubleshoot` plugin. It consists of free text that is appended to the system prompt. The addendum is optional, so a profile does not have to include one. It sits alongside the profile's other components: network rules, credentials, GitHub repository permissions and plugins.